**Deadline for the end-customer ZDR eligibility steps?**

By default, they're due before you offer an end customer (one of your platform's own customers) zero data retention (ZDR) on any Claude model that the eligibility check covers. There is one exception: if Anthropic has given you a later date for a specific model, complete the steps for that model by that date instead. The later date belongs to that model and doesn't move the deadline for the others. It also may not delay everything, because you might need to accept the Platform Zero Data Retention terms before that date arrives.